Month-end close, book reviews, bank feed coding, reconciliations and client reports are all tasks that one plugin in the Claude plugin marketplace says it handles. That list of five comes from the plugin's own marketplace listing, where it describes bookkeeping for QuickBooks Online and Xero carried out inside Claude. The plugin making the claim is NumbersGame.